**Showing users Claude's reasoning before the answer**

An interface built on the Claude API can present a condensed view of what Claude reasoned first, followed by the final reply. It needs a streaming request whose `thinking` field has `display` set to `"summarized"`. Timing depends on the model: with Claude Opus 5.6 and Claude Sonnet 5.6, the text of a summary comes only once the reasoning has finished, and a streamed estimated token count (in beta) can show progress in the meantime. This summary-then-answer approach is called streaming thinking summaries.